The user profile ID is what a Claude request carries in order to use the user profiles feature. On Amazon Bedrock's `bedrock-runtime` endpoint, two rules govern it. The model being called has to be one that accepts a user profile ID, and the ID belongs in the request body. A header is the wrong place for it on this endpoint.